**How do I avoid confirming the same tool call twice?**

*Python SDK, Claude Managed Agents (beta). I want a handler that prompts once per call and behaves sensibly when nobody's at the keyboard.*

Track the IDs you've handled in a per-session set named `confirmed`, and run this for each tool-use event in your stream loop:

```python
if event.evaluated_permission == "ask" and event.id not in confirmed:
    confirmation = {
        "type": "user.tool_confirmation",
        "tool_use_id": event.id,
        "result": "allow" if approve(event) else "deny",
    }
    client.beta.sessions.events.send(session.id, events=[confirmation])
    confirmed.add(event.id)
```

An `evaluated_permission` of `"ask"` marks a call that is waiting for your decision. The SDK doesn't supply `approve()`: you write it to ask a person or apply your own rule, and it should deny when unattended. Subagent requests are cross-posted to the primary thread, so this one handler serves them too.